The setup file and its commands can be handed to another person. For customer-owned storage on Amazon S3 in Enterprise Frontier Safeguards (beta), an Organization Admin gets them from the **Create in AWS** step of the Claude Console's **Connect storage** dialog, but that admin doesn't have to be the one who runs them. Send the file and the commands to whoever will run them in AWS, wait until that person has finished, and then click **Test setup**.